**Program approval is separate from feature approval**

An entity that Anthropic has approved for Enterprise Frontier Safeguards is not thereby approved for a given feature such as `cmek` (customer-managed encryption keys). Each feature has to be checked in the `features` map. The program-level decision reads `active` after approval and `pending` before Anthropic has decided. It reads `rejected` both for an entity that was declined and for one that was removed from the program. On the Claude API's beta user profile this decision is `programs.efs.status`; `user-profiles-2026-09-04` and earlier beta headers return no `programs` object.